The finance lead at a software company asks Ravi, its Claude Enterprise admin, two things before launch: how usage costs will be limited, and who gets the call when a team needs more. Ravi has no usage numbers yet and worries about guessing wrong. Both questions make up Spend, the fourth of the five Claude Enterprise rollout decisions: where caps sit, and who owns the escalation. Caps attach to groups, so Ravi places them on the groups that were defined in the Structure & Identity decision and names the person who owns escalation. His first figures do not have to be final, since caps get tuned once usage appears. He can tell finance that he will revisit the caps when real usage shows up.